**Q: My Claude Code refusal says the protected checkout `has git metadata that could not be resolved`, and it ends by advising me to recreate the worktree. Should I follow that?**

Ignore that trailing advice, and don't delete the worktree. It doesn't apply to these two endings:

- `the protected checkout <path> has a .git entry that could not be examined`
- `has git metadata that could not be resolved`

In both cases the faulty git metadata belongs to your main checkout, not to the worktree, which is the separate working directory Claude Code was going to use. Repair the main checkout and retry. Examples of what to look for are a permissions problem on its `.git` or a git `dubious ownership` refusal on it.